An indie game studio lets Claude agents grind through long engine-bug tickets and maxes out every quality knob by habit. The lead programmer wonders which settings actually pay.

The knob is the effort parameter, which governs thinking, tool calling and self-verification. For Claude Opus 5.5 on Anthropic's SWE-bench Pro subset, with costs per task and not per solved task:

| Effort | Tasks solved | Cost per task |
| --- | --- | --- |
| `low` | 87.4% | $0.11 USD |
| `medium` (default) | 92.8% | $0.21 USD |
| `high` | 95.3% | $0.29 USD |
| `xhigh` | 96.7% (a single run) | $0.74 USD |

Accuracy climbs steeply up to `high`, while `xhigh` adds little for much more money. Cutting back has a cost too: Claude Sonnet 5.5 at `medium` scored about 7 points below its default, `high`, for about 59% of the cost per task. On long-horizon coding, effort is a real tradeoff, so the studio sweeps levels on its own tickets.